**Don't assume the first content block is the answer**

Position is an unsafe way to find Claude's reply in the output of `ant messages create`, the `ant` CLI command for sending a message to the Claude API. A thinking block can come first in the `content` array, so a script that takes the opening element may not get the answer text. Filtering by block type avoids the problem, and no `jq` is needed:

```sh
ant messages create --model claude-opus-5-6 --max-tokens 1024 \
  --message '{role: user, content: [{type: text, text: "Name three rivers."}]}' \
  --transform 'content.#(type=="text").text' -r
```

The filter is a GJSON path given to `--transform`, and `-r` strips the quotes.